Grading essays in bulk, an exam-prep company already has a scheduler that hands jobs to idle machines. The team wants agent jobs to flow through that scheduler, with the machine that watches the queue doing none of the tool work.

In self-hosted Claude Managed Agents (beta), `ant beta:worker poll --on-work` calls a script for each claimed work item instead of running tools in process:

```bash
ant beta:worker poll --on-work ./submit-job.sh
```

The script gets the work item as JSON on standard input and session details as environment variables:

```bash
#!/bin/bash
work_item=$(cat)
echo "session $ANTHROPIC_SESSION_ID, work item $ANTHROPIC_WORK_ID"
```

The poller sets `ANTHROPIC_SESSION_ID`, the session that the work item represents, and `ANTHROPIC_WORK_ID`, the claimed work item. It also passes along `ANTHROPIC_ENVIRONMENT_ID` and `ANTHROPIC_ENVIRONMENT_KEY`. It doesn't set `ANTHROPIC_WORK_SECRET`, the work item's secret for its session, which you forward yourself.